**Which VS Code permission answer also allows deletes**

Deletes are covered by a permission answer whose name mentions only edits. In Claude Code for VS Code, that answer is "allow all edits". On December 3, 2026, Claude Code 2.1.336 reworded the answer on permission prompts, and from that release the prompt itself told the user that picking it permits deletes as well.